**Q: If I pass my own `MerchantAgentConfig` to the commerce-agents merchant MCP server, it gets reconciled with my backend's guardrail limits automatically, right?**

No. In the merchant-mcp-server of anthropics/commerce-agents, a `MerchantAgentConfig` handed to `build_server` is used as given. Keeping it consistent is your job. Guardrails run twice on this server: once when the backend stages a change, and again at apply time, in `check_apply_change`. The apply step re-checks the guardrail limits in the config you passed, so those limits should be the same ones your backend stages under. Being used as given also affects approval: your config needs `require_host_approval=False`, as `default_config` has, or every apply is held.